**Handling a Zoom WebSocket in Node.js**

A client listening for Zoom events reacts to four socket events: `open`, `message`, `close` and `error`. Incoming messages go through `JSON.parse`, and a `switch` on `event.event` picks the handling for each type. Reconnection logic belongs in the `close` handler.

```javascript
ws.on('open', () => {
  console.log('WebSocket connection established');
});

ws.on('error', (error) => {
  console.error('WebSocket error:', error);
});
```

This structure, built on the `ws` package with `axios` fetching the access token, is the Node.js quick start in `setup-zoom-websockets`, a skill in the Zoom plugin for Claude.